An open-source maintainer has `gh` signed in on a workstation, next to a scoring script that depends on binaries installed there. The project's agent on Claude Managed Agents should be able to trigger both, yet neither is a web API that the agent could simply call.

A host-side custom tool covers them. The shape that serves a third-party API, such as a Linear GraphQL call, also works for the `gh` CLI, local eval scripts, or anything else that needs host-side auth or binaries.

The maintainer declares one `type: 'custom'` tool per job on the agent, with no credentials. The orchestrator, meaning the process that reads the session's SSE stream, waits for an `agent.custom_tool_use` event whose `evaluated_permission` is `'allow'`, runs the command on the workstation, and returns the output in a `user.custom_tool_result` event through `events.send()`. The login stays on the host, and the container never sees it.